To take one Kubernetes cluster out of a Claude Enterprise MCP tunnel that other installs still serve, drop its replicas to zero, wait for its pods to be deleted, and uninstall only if the wait succeeds. Should the wait expire, a pod may be stuck, so inspect `kubectl -n mcp-tunnel get pods` before retrying. In the install's own cluster context, with the name `mcp-tunnel`, the Helm version is:

```bash
kubectl -n mcp-tunnel scale deployment/mcp-tunnel --replicas=0
kubectl -n mcp-tunnel wait --for=delete pod --timeout=330s \
  -l app.kubernetes.io/instance=mcp-tunnel,app.kubernetes.io/component=gateway &&
  helm uninstall mcp-tunnel -n mcp-tunnel
```

Leave off the final command and its `&&` on Argo CD or `kubectl apply`.